A product marketer named Tomás has a quarterly briefing due. He needs three short overviews: what buyers in his market are researching right now, how much attention rival products are getting, and how customers feel about his own product. Reading everything by hand would take days.

The G2 MCP server, a plugin on the Claude marketplace, covers those same three subjects. Its listing says the server lets AI summarize in-market buyer research, competitive interest and customer sentiment from the G2 platform. The summaries draw on the real-time Buyer Intent and review insights that the server brings into AI workflows.

Tomás can add the plugin through the "Add to Claude" link on its marketplace page. Among its tools are `browse_product_buyer_intent`, `browse_competitive_intelligence` and `list_product_reviews`, whose names line up with the three overviews he needs.